The `initial_events` field seeds a Claude Managed Agents (beta) session with events at the time it is created. It is an optional array, and its entries are processed in order. Two event types are supported, `user.message` and `user.define_outcome`, and no other type is accepted. The array holds at most 50 events. SDK naming varies: Java and PHP call the field `initialEvents`, and C# and Go call it `InitialEvents`.